A pet-care app answers owners' feeding questions through the Claude API. Its backend developer wants each owner's traffic to be distinguishable to Anthropic and plans to build a label from the owner's name and postcode, so that the label is readable in logs.

Claude API user profiles work differently: the developer doesn't compose the identifier. When the app creates a user profile for an end customer (here, a pet owner using Claude through the app), Anthropic gives the profile an ID. That ID is opaque and holds none of the details the app provided, so no name or postcode can be read from it. The app sends this ID with every request it makes for that owner. Identifying information about the owner isn't required to create or use the profile in the first place.